**Q: First week with the Claude API here. People keep saying "alias" and "pinned snapshot" when they talk about model names, and I'm lost. What should I read?**

Read "Model IDs and versioning" in the Claude Platform docs, at https://platform.claude.com/docs/en/about-claude/models/model-ids-and-versions. It explains how all three things work: model IDs, aliases and pinned snapshots.

A model ID is the string that identifies a model, such as `claude-opus-5-5` for Claude Opus 5.5 on the Claude API. The string can vary by platform. The same model is `anthropic.claude-opus-5-5` on Amazon Bedrock and `global.anthropic.claude-opus-5-5` on Amazon Bedrock (bedrock-runtime). For what makes a name an alias or a pinned snapshot, go to that versioning page.